Editors at a crossword-publishing studio want a history panel for the clue-writing guide that their agent follows: past revisions in a column, and a button labeled "publish revision" underneath. The developer needs to know which backend calls feed each part.

The guide is a custom skill, an uploaded set of instructions for a Claude Managed Agents agent, and Claude Platform's Skills API keeps each skill's revisions as versions. Both parts of the panel use the same path, the collection of one skill's versions, with the skill's ID as `{id}`:

```
GET  /v1/skills/{id}/versions    List Versions
POST /v1/skills/{id}/versions    Create Version
```

`GET` fills the column and `POST` backs the button. Because the path contains the skill ID, each call concerns that skill's versions alone, so a panel for a second guide uses that guide's ID.